An IT manager's leaderboard of heavy Claude users suddenly lists the same engineer three times, right after a colleague added a breakdown by model. The script calls `GET /v1/organizations/analytics/user_usage_report`, the legacy per-user token usage report for Claude Enterprise organizations, which needs an API key with the `read:analytics` scope.

The repeats are expected. The `data` array holds one row per user only until `group_by[]` (a breakdown by a dimension) or `bucket_width` (a breakdown by time) splits that user's usage across several rows. Rows arrive ranked by `order_by` in the `order` direction, which default to `total_tokens` and `desc`. Every row's `actor` is the user the usage is attributed to, and it is always a `user_actor`. For one line per person, the manager drops both `group_by[]` and `bucket_width`. New integrations should use `GET /v1/organizations/analytics/usage` instead.